**`model_does_not_support_mid_conversation_system`**

`model_does_not_support_mid_conversation_system` is a validation error in Claude Managed Agents (beta). The API returns it when you send a `system.message` event, which adds system-level context to a session, and the agent's primary model does not support mid-conversation system injection. The event is rejected. The Managed Agents row in the availability listing for mid-conversation system messages shows whether a model supports the event.